A live-captioning vendor ships its glossary helper to customers on several clouds and wants the quicker option everywhere. The developer assumed one flag would do it, until a Microsoft Foundry customer came along.

Fast mode for Claude Fable 5.2 is selected differently by platform:

| Platform | How to select it |
|---|---|
| Claude API (Messages API requests) | `speed: "fast"` |
| Claude Models on Google Cloud (Anthropic managed) | `speed: "fast"` |
| Claude Models on Google Cloud (Google managed) | `speed: "fast"`, with prices set by Google Cloud |
| Claude in Microsoft Foundry | a `claude-fable-5-2-fast` deployment, with `speed` left out |

On Claude in Microsoft Foundry, fast mode has its own model ID and applies to deployments hosted on Anthropic. The vendor's adapter therefore needs a branch: add the `speed` setting on the first three platforms, and on Foundry change the deployment target and omit the setting.